"Projects redesigned: from folder to conversation" is the title of the announcement that Anthropic published on September 17, 2026 to introduce a new experience for Claude projects, available in beta in Claude Code. Anthropic explained the change by pointing to how multi-session work used to go: a user managing several sessions across a build had to divide the work, juggle the handoffs between sessions and stitch the results back together.